**`significant` on a hillclimb `SplitScore`: significant compared with what?**

Compared with the baseline, which is the first entry in the `variants` array of the hillclimb state (schema v2). A `SplitScore` holds a score with optional interval and count fields, and its optional `significant` boolean records whether that score stands apart from the baseline. The flag has a visible effect when it is false: the report greys out the score and attaches a "within noise" badge. This object would be rendered that way:

```json
{ "score": 0.74, "ci_lo": 0.66, "ci_hi": 0.82, "n": 50, "significant": false }
```

A greyed score is therefore not an error or missing data. It marks a result that is within noise relative to the baseline.